A logistics startup runs three AI agents alongside four human coordinators. Priya, who leads operations, keeps noticing that what one agent learns never reaches the others or the people, and she goes looking in the Claude marketplace for something built for a mixed group like hers.

One plugin listed there is Meko, whose tagline reads "Shared context for agents that work and learn together." Its listing calls Meko a data-persistence cloud platform for hybrid teams, and it defines a hybrid team as one made up of AI agents and humans. That matches Priya's setup: software agents and people working on the same problems. Data persistence here means that information is kept rather than lost when a session ends, and Meko keeps it in the cloud. Priya can install it from the Meko page in the Claude marketplace with the "Add to Claude" button.